**Letting a model drive the helpers in a 3D printing workshop tool**

A makerspace volunteer has a slicing utility full of helper functions. She wants Claude Sonnet 4.6 to combine them in short scripts, without redesigning the utility, and Anthropic's managed offering doesn't fit her setup.

Client-side direct execution is the smallest way to implement the programmatic tool calling pattern, where Claude calls tools from code. She provides a code execution tool, describes the available functions, and has her application run Claude's code locally, where those functions are defined. Re-architecting is minimal, and she keeps full control over the environment and instructions.

Two risks come with it: untrusted code runs outside any sandbox, and tool calls can be vectors for code injection. She should choose it only if her application can safely run arbitrary code, she wants the smallest implementation, and the managed feature on Claude Platform doesn't meet her needs.